**One Audience mapper or two? And which field takes the URL?**

*I'm adding a client scope for an MCP server that self-hosted Claude Managed Agents call, and Keycloak offers both a custom audience and a client audience.*

Every client scope for the MCP server gets one **Audience** mapper on its **Mappers** tab, with the MCP server's URL in **Included Custom Audience**. A second **Audience** mapper is needed only when the realm has an introspection client, the extra client that you add if the MCP server introspects tokens. That mapper names the introspection client in **Included Client Audience**.

On the same client scope's **Settings** tab, turn on **Include in token scope**. Repeat all of this per scope, including the ones that the server adds later.